Lena runs platform engineering for a company with two divisions. One provides Claude access through its AWS account and the other through Google Cloud. Developers from both keep asking her how to point their terminal coding assistant at the right cloud.

Claude Code in the terminal supports both, each selected by an environment variable. For an organization that uses Amazon Bedrock, the developer runs this line, configures AWS credentials, and then runs `claude`:

```
export CLAUDE_CODE_USE_BEDROCK=1
```

For an organization that uses Google Vertex AI, the developer runs this line, configures GCP credentials, and then runs `claude`:

```
export CLAUDE_CODE_USE_VERTEX=1
```

The variable is only one of the three steps, so Lena's onboarding note lists all of them for each division: export the variable, set up that cloud's credentials, start `claude`.